The `performance-review` skill in Anthropic's human-resources plugin (GitHub repository anthropics/knowledge-work-plugins) names four situations it is meant for. The first is the start of review season, when a person needs a self-assessment template. The second is writing a manager review for a direct report. The third is preparing rating distributions and promotion cases for calibration. The fourth is turning vague feedback into specific behavioral examples.